**Pull request description: time the summary request only**

*What changes.* The nightly summary call to `claude-opus-5-6` now runs a timing middleware. Middleware is the Anthropic SDK hook that runs our code before a request is sent and after its response arrives. The shared Anthropic Python SDK client keeps its existing `logging_middleware`, which prints each request and response status, and is otherwise untouched.

```python
import time
from typing import Any

from anthropic import Anthropic, APIRequest, APIResponse, CallNext


def timing_middleware(request: APIRequest, call_next: CallNext) -> APIResponse[Any]:
    start = time.perf_counter()
    response = call_next(request)
    print(f"took {time.perf_counter() - start:.2f}s")
    return response


client = Anthropic(middleware=[logging_middleware])

message = client.with_middleware(timing_middleware).messages.create(
    model="claude-opus-5-6",
    max_tokens=1024,
    messages=[{"role": "user", "content": "Hello, Claude"}],
)
```

*Behavior.* This request is both logged and timed. All other requests made on `client` are only logged. `with_middleware()` returns a copy of the client, and in that copy the client's own middleware comes first and the added middleware comes last.

*For reviewers.*

- Do not add code that closes the copy. It shares its HTTP client with `client`.
- The printed duration covers one attempt. The SDK sends each automatic retry through the whole middleware chain, so a retried call prints several durations.

*Model coverage.* We may move the job to another model later. Middleware supports these Opus models: `claude-opus-5-6`, `claude-opus-5-5`, `claude-opus-5`, `claude-opus-4-8`, `claude-opus-4-7`, `claude-opus-4-6` and `claude-opus-4-5-20251101`. For Sonnet the list is `claude-sonnet-5-6`, `claude-sonnet-5-5`, `claude-sonnet-5` and `claude-sonnet-4-6`, and for Haiku it is `claude-haiku-5-5` and `claude-haiku-4-5-20251001`.